**I set `drop_block` and added the beta header, and the Claude API still says the header is required. Why?**

The header never reached the API. When a request has no beta header, the "bound to a different conversation" error appends this sentence:

```text
That setting requires the `thinking-binding-controls-2026-08-01` value in the `anthropic-beta` header.
```

Seeing it after you've added `anthropic-beta: thinking-binding-controls-2026-08-01` means the value went missing on the way. A proxy or library between your code and the API might have stripped it, so check what leaves that layer.

A separate error ending in `block_binding: Extra inputs are not permitted` has two possible causes. One is the same missing header. The other is that thinking is turned off for the request.